HubSpot, Notion, Gmail and Google Calendar were once separate silos at a portfolio monitoring firm and now operate together by way of Claude's integrations with the Model Context Protocol (MCP). At the same firm, staff without technical roles create real-time dashboards using Claude Artifacts and shared prompts that understand its business systems and data relationships, so the Analytics team is no longer a bottleneck. Anthropic's case study reports both changes at Chronograph, a Claude Enterprise customer.